The README for `diligence-grid`, Anthropic's managed-agent template for data-room review, warns that "every cell is a lead, not a finding." A diligence grid does not count as a representation, a disclosure schedule or a diligence memo until a lawyer has read the underlying documents. The expected workflow has the reviewer read the underlying document, check the verbatim quote attached to the cell, and mark the `Verified` column. A lawyer then decides what goes into a rep, a schedule or a memo.